**An auto-approve rule that matches on text**

Noor's TypeScript Agent SDK app approves any tool whose name starts with `mcp__tickets__`, because her own ticket server has that name. For other tools, it shows a web dialog with the server's name inserted straight into the HTML.

Both habits need to change. Trust decisions about an MCP server should rest on `source` in `McpServerProvenance`, not on `name` or the `mcp__<server>__` tool-name prefix. `source` says where the definition came from, and only an in-process server that her application registered reports `sdk`. For any other source, `name` is untrusted text that must be escaped before display.

```typescript
function describe(server: McpServerProvenance, escape: (s: string) => string) {
  const own = server.source === "sdk";
  return { own, label: own ? server.name : escape(server.name) };
}
```

Here `escape` is her own HTML-escaping function. The object arrives as `mcpServer` in the `CanUseTool` options and requires Agent SDK v0.3.274 or later.